A product manager is writing a roadmap for an agent product built on the Model Context Protocol (MCP). She has penciled in "adopt the new agent add-on to the protocol" and wants to confirm what the community will actually deliver.

She should treat that line as uncertain. The planned output of the MCP Agents Interest Group is a published evaluation of whether an Agents Extension is needed to complement Tasks. The evaluation is to be supported by documented use cases and relevant prototype evidence. Based on it, the group takes one of three paths: it recommends evolving Tasks, it recommends an Agents Extension, or it documents how existing MCP primitives are sufficient. Only one of those paths is a recommendation for an extension. The charter lists the evaluation as In Progress with no target date, so her roadmap cannot attach a delivery date to it.